**No error for wrong names in MCP `configs`**

An MCP toolset's `configs` accepts a name that matches no tool without raising an error in Claude Managed Agents on Amazon Bedrock (beta). Two outcomes can follow. A tool meant to be disabled can remain enabled, and under the `auto` or `always_allow` permission policy a call meant to be held for approval can run without it. Compare the names with the AgentCore Gateway's tool list again any time its targets or tools change.